# Does VeriActa fit a legal question? A decision guide

Three checks help in deciding whether VeriActa, a plugin in the Claude marketplace, matches a legal research question. Each check rests on what the plugin's own marketplace listing says.

**1. Which jurisdiction is involved?** The plugin includes a component called veriacta, whose stated job is to answer questions about the law of the EU and of European countries. The listing says that its national coverage currently takes in these countries, among others:

- Denmark, Finland, Sweden and Estonia
- Germany, France, Ireland and the Netherlands
- Italy and Spain
- Poland, Czechia and Slovakia

A question about EU law, or about Czech or Irish law, therefore falls within the stated scope. A question about the law of a country outside Europe does not match the component's description.

**2. Does the date matter?** VeriActa is described as supplying provisions, the individual parts of a legal text, "as in force on any date." A researcher who needs the wording of a Spanish provision as it stood at some earlier time is asking for what that phrase describes.

**3. Is a citation to official law needed?** The listing presents VeriActa as a source of official EU and national law for AI assistants, and it says that the provisions are cited.

When the three answers line up, the plugin can be found at claude.com/marketplace/plugins/veriacta. It comes in two parts. Alongside the question-answering veriacta component is a connector with a capitalized name, Veriacta, which connects to veriacta.ai.